Someone at an antiques auction house submitted the same batch of catalog descriptions twice, and the developer finds no trace of the requests in the project's logs. The catalog tool uses Claude Models on Google Cloud (Anthropic managed), the Claude API run by Anthropic and reached through a Google Cloud project.

Cloud Audit Logs records this offering's API activity under `claude.googleapis.com`, and each route belongs to one of two log types. Data Access logs cover most routes, including batches, and are off by default. Admin Activity logs are always on.

The offering's IAM permissions reference lists its permissions, roles, and audit log types:

https://platform.claude.com/docs/en/api/claude-models-on-google-cloud-anthropic-managed-iam-permissions

There the developer can look up log types by route and review the roles that control who may call the API. To record future requests, the developer turns on all Data Access log types for `claude.googleapis.com`, because different routes use different ones.